**Q: During testing of our Zoom Cobrowse setup, the agent's view showed a field that we meant to hide. I've done plenty of front-end work but haven't touched this SDK before. Where would you look first?**

Look at the markup of that field. For the issue of an agent seeing sensitive data, the co-browsing guide in the partner-built Zoom plugin (anthropics/knowledge-work-plugins on GitHub) says to verify that the `.pii-mask` class is applied to the sensitive fields. The guide states that any field with that class gets masked, meaning hidden from the agent. The class appears as a selector in the guide's `piiMask` settings:

```javascript
piiMask: {
  maskType: "custom_input",
  maskCssSelectors: ".pii-mask"
}
```

Among its best practices, the guide also advises using `.pii-mask` liberally.